Tomás, a bootcamp graduate in his first job, is writing instructions for an automated reviewer on GitHub. His draft says only "Please review this pull request", and a colleague asks what context it gives about the repository or the change. The solutions guide for Claude Code Action, a Claude Code action for GitHub pull requests and issues, has a rule for this. `docs/solutions.md` in anthropics/claude-code-action advises always including `REPO` and `PR NUMBER` in a review prompt for context.

The examples put both at the top of the `prompt` input:

```yaml
          prompt: |
            REPO: ${{ github.repository }}
            PR NUMBER: ${{ github.event.pull_request.number }}
```

`REPO` takes its value from `github.repository`, and `PR NUMBER` takes its value from `github.event.pull_request.number`. Tomás adds these two lines, leaves a blank line, and writes his review instructions below them, as the guide's examples do.